**`--restricted` in Claude Code**

The `--restricted` flag arrived in Claude Code 2.1.248 (August 27, 2026). It removed the built-in tools that run commands or code, along with `WebFetch`, unless those tools were named in `--tools`. File tools stayed confined to the working directory, `bypassPermissions` was refused, and user, project and local settings files were ignored. Setting an environment variable had the same effect as passing the flag:

```bash
claude --restricted
CLAUDE_CODE_RESTRICTED=1 claude
```